To check in Python whether Claude is issuing multiple tool calls per response, save each Message object from `client.messages.create` in a list named `messages`. Filter that list to responses holding a `tool_use` block, total those blocks, and divide by the filtered count, substituting 0.0 for an empty list.

```python
tool_call_messages = [
    msg for msg in messages if any(block.type == "tool_use" for block in msg.content)
]
total_tool_calls = sum(
    len([block for block in msg.content if block.type == "tool_use"])
    for msg in tool_call_messages
)
avg_tools_per_message = (
    total_tool_calls / len(tool_call_messages) if tool_call_messages else 0.0
)
```

Working parallel tool use on the Claude API should leave `avg_tools_per_message` above 1.0.